**Which hosts a credential may list on a self-hosted server**

A secret that the egress gateway of self-hosted Claude Managed Agents inserts into sandbox requests can be tied only to hosts that the server already allows. If an environment variable credential is meant for `api.github.com`, that hostname must be in the server's `egress.allowed_hostnames` list, or the server refuses the request with a `400` error. The credential names its hosts in `allowed_hosts` (Java and PHP: `allowedHosts`; C# and Go: `AllowedHosts`). That field sits in `networking` (C# and Go: `Networking`), where `limited` is the required type.